**The `.button` rule for an MCP App in Claude**

`.button` is an example CSS class that styles a button in an MCP App, an interactive interface within Claude's conversational flow. It pairs the inverse background token with the inverse text token, then adds semibold weight and the medium radius. Each value is a style variable supplied by the host client.

```css
.button {
  background: var(--color-background-inverse);
  color: var(--color-text-inverse);
  font-weight: var(--font-weight-semibold);
  border-radius: var(--border-radius-md);
}
```